**Can a Claude Tag domain rule be finer than a whole host? I'd like to allow only the docs section of a site.**

Yes. In the Claude Tag API, which is in beta for Claude Enterprise organizations, a domain entry allows or blocks a host for a bundle, and its `match` object has four fields that narrow or widen it. `hosts` is required for both allow and block entries, and it takes names like `example.com`, or `*.example.com` for the subdomains. `methods` lists HTTP methods, `ports` lists port numbers, and `path_patterns` lists regular expressions for the path.

For your case, send this body to `POST /bundles/{bundle_id}/domains`:

```json
{
  "match": {"hosts": ["example.com"], "path_patterns": ["^/docs/"]},
  "action": {"type": "allow"}
}
```

Without `path_patterns`, an entry applies to every path.